Kwame manages IT for a community college and is sketching a whiteboard diagram for a colleague: what happens between a lecture ending on Zoom and the files landing on the college's storage? He wants the order right before anyone writes code.

The Zoom plugin's Recording & Transcription guide, part of the partner-built Claude plugin in Anthropic's knowledge-work-plugins repository, lays out the recording flow in five steps:

1. The meeting ends.
2. The cloud recording processes.
3. The `recording.completed` webhook fires.
4. The app downloads the recording files through the API.
5. The app gets the transcript through the API, if transcripts are enabled.

The download therefore follows the webhook, which arrives after processing, rather than following the end of the meeting directly. Kwame marks step five as conditional on his diagram, since it only applies when transcripts are enabled.